**Q: I want Claude to build me an interactive page for trying out different button and card looks. Which playground template covers that kind of thing?**

That is the design-playground template, part of the playground skill in the Playground plugin (GitHub repository anthropics/claude-plugins-official). A playground is a self-contained HTML file with interactive controls, a live preview and a prompt you can copy back into Claude. The design-playground template is the one meant for visual design decisions: components, layouts, spacing, color, typography, animation and responsive behavior. Buttons and cards are components, so they fall within its scope. The skill has separate templates for other jobs: data-explorer for data and query building, concept-map for learning and exploration, and document-critique for document review.